Which credential a Zoom Contact Center integration needs depends on the use case. Chat, video and ZVA entry points call for an `entryId`. Scheduled callbacks and campaign/tag use cases call for an `apiKey`. When the integration needs in-client app behavior, the Zoom App credentials and required scopes should be checked as well. This mapping is given in step 2, "Confirm Required Credentials", of the Contact Center Android 5-Minute Preflight Runbook in the Zoom plugin for Claude.